**Which numbers may appear in a 1099 packet**

A business's employer identification number (EIN) can be shown on a 1099, and it is the single deliberate exception to a stricter rule. A contractor's Social Security number, a full bank account number and a full card number are all kept out of the packet, out of the conversation and out of any rendered page. Claude is given this rule by `tax-season-organizer`, the skill in Anthropic's small-business plugin that prepares quarterly estimates and year-end 1099 materials for a business owner's accountant.